# Memo to the platform team: token counting in our two clouds

**Subject:** Which Claude models we can count tokens for

We plan to size prompts before sending them to Claude, using Claude Platform's token counting for the Messages API. It estimates the input tokens in a message. Support is limited to select models, with the selection set per platform: six platforms take all models, and Amazon Bedrock (bedrock-runtime) takes four. We use Google Cloud and bedrock-runtime, so we fall on both sides of that split.

**Google Cloud.** There is nothing to decide here. Whether our Claude Models offering is the Anthropic managed one or the Google managed one, Messages API token counting is Available on all models.

**Amazon Bedrock (bedrock-runtime).** Counting goes through Amazon Bedrock's `CountTokens` API, and coverage by model family is as follows:

| Family | Countable on bedrock-runtime |
| --- | --- |
| Opus | Claude Opus 4.6, Claude Opus 4.5 |
| Sonnet | Claude Sonnet 4.6 |
| Haiku | Claude Haiku 4.5 |

Please match version numbers exactly against this table. Claude Opus 4.7 and Claude Opus 4.8 are not in the Opus row, and Claude Haiku 5.5 is not in the Haiku row.

**Actions.**

1. Each bedrock-runtime service owner confirms that the service's model is one of the four above.
2. Owners of Google Cloud services can go ahead with any model.
3. Everyone treats results as estimates, because the input tokens used at message creation might differ slightly.